An engineer at an online retailer, Amara, belongs to both the Mobile group and the Payments group. The retailer's Claude Enterprise Owner has given each group different Claude Code settings, and Amara expects to receive a blend of the two.

She gets no blend. With group-based Claude Code settings on Enterprise plans, the organization ranks its groups, and each member gets the whole configuration of their highest-ranked group. Configurations don't merge. If Payments is ranked above Mobile, Amara receives the entire Payments configuration of server-managed settings and nothing from the Mobile one. If the ranking is reversed, she receives the Mobile configuration in full. For a member in several groups, then, any setting the Owner wants that member to have must be in the configuration of the highest-ranked of those groups.